An agent that reasons after each tool result is not tied to the Claude API. Microsoft Foundry, Claude Platform on AWS, Amazon Bedrock, Amazon Bedrock (bedrock-runtime), and Claude Models on Google Cloud in its Google managed and Anthropic managed versions all offer the capability as stable. None of them lifts the requirement for Claude Haiku 4.5 and Claude Opus 4.5, which need the beta plus extended thinking, a deprecated feature. The capability is called interleaved thinking.